**`additionalContext` from Agent SDK hooks**

`additionalContext` is text that a hook callback in the Claude Agent SDK can return to add information to the conversation. Returned from a `UserPromptSubmit` or `PostToolUse` hook callback, it updates Claude's instructions in the middle of a session. Write it as a factual statement, such as "The workspace is now read-only". The SDK inserts the text at the point in the conversation where the hook fired, so the system prompt that Claude Code recorded for the session stays unchanged.